People who need a spreadsheet, slide deck or document in their own language can get one from Claude, with formatting and regional standards handled properly. Multilingual support extends to the interface they work in as well as to the contents of the files Claude produces. It comes with code execution and file creation, the capability that lets Claude run code to build downloadable files on every plan, whether on the web, Claude Desktop or Claude Mobile.